Clusters that run NodeLocal DNSCache on GKE have a `kube-dns-upstream` Service in `kube-system`, and the sandboxes chart of self-hosted Claude Managed Agents needs its clusterIP:

```bash
kubectl -n kube-system get svc kube-dns-upstream -o jsonpath='{.spec.clusterIP}'
```

Put the result into `cma-values.yaml` as `gke: {dns: nodeLocalCache, kubeDnsUpstreamIP: <address>}`. A cluster on Cloud DNS for GKE, the setup found on Autopilot clusters, takes a shorter line with no address in it, namely `gke: {dns: cloudDns}`.